**The "Custom" role type and grant access in Claude Enterprise**

"Custom" is the role type that a member of a Claude Enterprise organization needs on the Members page in order to get access to a grant through a custom role. A grant is a program that Anthropic issues to an organization approved for a verification program. Custom roles do not cover Owners and Admins who keep their built-in role.